# Access in Claude Code Depends on the Account Type

Organizations reach Claude Code through Team or Enterprise plans, the Claude Console, or Bedrock and Vertex, and several access questions have answers specific to each route.

*Team and Enterprise plans.* A member who should have access may see an error saying that Claude Max, Ultra, or Pro is required to connect to Claude Code. The message means that the member picked the wrong login method on the setup screen. Running `/login` once more and choosing the account associated with the primary work email address is the remedy to try.

*Enterprise plans.* These plans include dynamic workflows, which let Claude take on a migration, an audit or a bug hunt across a whole codebase and see it through in a single Claude Code session. The default matters here: on June 8, 2026 the feature becomes available and is turned on for the entire organization. Since a run may continue for hours and use more tokens than a typical session, admins should decide on access ahead of that date.

*Claude Console.* To keep Opus out of Claude Code for the whole organization, Console users configure rate limiting in their Console organization.

*Bedrock and Vertex.* The equivalent step is setting the Opus rate limit to 0 in the Bedrock or Vertex project settings. Disabling Opus in Vertex is not dependable alone, because users may still be able to switch models in Claude Code. That is why rate limiting is the most effective way to block it.